Anyone who wanted full details on who could enter the Claude 4 Invite Contest and how it was played was directed to one document. The contest offered four months of the Max plan to randomly selected Claude users who referred new users. Its eligibility requirements and rules of play were set out completely in the Claude 4 Invite Sweepstakes Official Rules.